Two partners run a small print shop. Lena remembers command names and likes picking from menus, while Arjun would sooner just say what he wants. Both use the Small Business plugin in Claude and want to start the same jobs.

The plugin supports both habits. Its jobs are skills, each a set of instructions for a specific task, and there are two ways to run one. Lena types `/` in the chat bar and picks the skill from the list that appears, for example `/close-month`. Arjun describes the job in plain English, such as asking Claude to close the books for the month, and Claude picks the skill that fits. Whichever route starts it, Claude follows that skill's instructions for the task.